`was sent after the call ended` is part of a 400 `invalid_request_error` message that the Claude Messages API returns for async tools. The call in question had a running result (`status: "running"`), then a final result, and then one more result. A call accepts no more results after its final one. To fix the request, drop the result that came after the final result; Claude doesn't receive the output it held.